Checking a spreadsheet for inaccurate formulas, errors and common mistakes can be done at three scopes with Claude's Model Builder plugin: a range that has been selected, one sheet, or the whole model. Financial-model integrity checks, for example confirming that the balance sheet balances, are part of what it covers. The skill within Model Builder that performs this review is named `audit-xls`.